Legacy zero data retention (Legacy ZDR) blocks one step of setting up customer-managed encryption keys (CMEK) for Claude. An organization that uses Legacy ZDR can't attach a key to a workspace that doesn't retain data, because a CMEK key works only with a workspace that does. The block lifts once that workspace is switched to **Standard data retention**, so an administrator makes the retention change first and attaches the key afterward.